A streamer named Callum wants an overlay that stays above his game, reacts to a hotkey, and alerts him when a segment ends. He installs one that another Claude user shared and is met with several prompts, each carrying a warning.

An artifact installed as an app in Claude Desktop (beta) must ask before using any of five permissions, and Callum answers each with "Allow" or "Don't allow." Notifications shows alerts while he uses other apps. Keyboard shortcuts responds to key combinations while other apps are in use. Float over other windows draws above other windows and reads the mouse cursor's position. A menu bar item (macOS) or system tray icon (Windows) shows while the app is open. Full access to this computer runs programs and reads, changes, or deletes files.

The warning appears when an app comes from outside the user's organization or Claude can't tell who made it.